**Migration guide: moving a Claude Managed Agents environment from `unrestricted` to `limited`**

Many prototypes on Claude Managed Agents begin with the open network policy on their environment, the configuration template that session containers are started from:

```json
{ "networking": { "type": "unrestricted" } }
```

With this setting the container has full egress, apart from a general safety blocklist, and the network policy places no limit on the `web_search` and `web_fetch` tools. Changing the type to `limited` reverses the default: everything is denied until it is opted in. Three optional fields do the opting in: `allowed_hosts`, `allow_package_managers` and `allow_mcp_servers`. Both flags default to `false`, so whatever worked implicitly before must now be declared.

1. **Installed packages.** If the environment uses `packages`, set `allow_package_managers: true`, which permits PyPI, npm and similar registries. Without the flag the request is rejected with a 400. Putting the registry's hostname in `allowed_hosts` does not substitute for it.
2. **MCP servers.** If the agent declares MCP servers, choose one of two routes. Setting `allow_mcp_servers: true` permits the configured endpoints with no list to maintain. Alternatively, add each server's domain to `allowed_hosts`. With neither in place, creating a session for that agent returns a 400 that names the blocked hosts.
3. **Other hosts.** Add every API or site that code in the container calls to `allowed_hosts`.
4. **Web tools.** After the switch, `allowed_hosts` also governs `web_search` and `web_fetch`, and the two flags contribute no hosts to them.

An agent that installs packages and has a single MCP server could end up with:

```json
{
  "networking": {
    "type": "limited",
    "allow_package_managers": true,
    "allowed_hosts": ["mcp.example.com"]
  }
}
```

An update to an environment applies only to new containers. Sessions that already exist keep their original configuration.